**A network error just when the brief was due**

Often 60 seconds is all a reverse proxy or load balancer allows a quiet response by default, while a research turn in the Chat SDK × Claude Managed Agents quickstart keeps `/api/chat` open for minutes. The proxy closes the response and the browser shows a network error, so anyone deploying must increase the proxy's idle/read timeout on this route. Locally nothing sits in between. Node itself is not the cause: its socket inactivity timeout is off by default, and `src/main.ts` disables the request timeout with `requestTimeout: 0`.